**Q: Minimum required metadata for an Agent Skill's `SKILL.md`?**

Two fields in the YAML frontmatter, the metadata block of the `SKILL.md` file: `name` and `description`. Both are required, and each has its own validation rules.

* `name`: up to 64 characters, made of lowercase letters, numbers and hyphens only, with no XML tags and no reserved words.
* `description`: up to 1,024 characters, non-empty, with no XML tags.

These two fields are also what gets pre-loaded at startup: the name and description of every Skill go into the system prompt, while the rest of `SKILL.md` is read only when the Skill becomes relevant.